**Code review: a custom embedding search tool for the Claude API**

This change adds a client-side tool that ranks our catalog with embeddings and tells Claude which deferred tools to load. Deferred tools are those marked `defer_loading: true`, which enter context only after discovery. The approach is supported: a custom tool can return `tool_reference` blocks, which name tools, and the API expands them as it would for its built-in regex and BM25 search. Two problems block the merge.

**Comment 1: wrong result format.** The handler replies with this block:

```json
{
  "type": "tool_search_tool_result",
  "tool_use_id": "toolu_your_tool_id",
  "content": {
    "type": "tool_search_tool_search_result",
    "tool_references": [{ "type": "tool_reference", "tool_name": "discovered_tool_name" }]
  }
}
```

That shape is the server-side format belonging to Anthropic's built-in tool search. Client-side implementations always use a standard `tool_result` with the references in its content array:

```json
{
  "type": "tool_result",
  "tool_use_id": "toolu_your_tool_id",
  "content": [{ "type": "tool_reference", "tool_name": "discovered_tool_name" }]
}
```

**Comment 2: the index and the request disagree.** Our embedding index lists tools that the request builder leaves out of `tools`. Each referenced tool must have a matching definition in the top-level `tools` parameter, normally with `defer_loading: true`. When one is absent, the API answers with a 400 `invalid_request_error` such as "Tool reference 'unknown_tool' not found in available tools". Please send a complete definition for anything the search can return:

```json
{
  "name": "my_tool",
  "description": "Full description here",
  "input_schema": {
    "type": "object"
  },
  "defer_loading": true
}
```